**Q: Need to make an incompatible change to an MCP event's schema. What's the recommended route?**

Give the new version a new name. SEP-3415, the MCP Events extension proposal created 2026-10-05 (protocol revision `2026-07-28` and later), says that a breaking change SHOULD be published under a new event name and served alongside the old one for a migration period. After that period, the old name is removed.

Subscriptions can outlive the `events/list` response they were created from, so an event type's `inputSchema` (subscription arguments) and `payloadSchema` (delivered `data`) should change only additively under the same `name`. Removing, renaming or retyping a field, narrowing an enum, or rejecting previously accepted arguments should not happen in place. When you finally remove the old name, your server SHOULD end the remaining push and webhook subscriptions with each mode's termination signal.